Olek opens the plan file from his bar studying and wants to understand the nested entries, and why one list is blank.

In the `study-plan.yaml` template of the study-plan skill (Law Student plugin, Anthropic's claude-for-legal repository), each phase has a `name`, `start`, `end` and `focus`. Each subject has a `priority`, `weekly_hours` and a `methods` list. Each scheduled date lists sessions with `subject`, `method` and `duration_min`, plus `n_questions` for MBE sessions:

```yaml
subjects:
  evidence:
    priority: high  # weak
    weekly_hours: 5
    methods: [mbe, flashcards, essay]
schedule:
  - date: 2026-05-08
    day: Thursday
    sessions:
      - subject: Evidence
        method: mbe
        duration_min: 60
        n_questions: 25
session_history: []
```

The blank list is expected. `session_history` starts empty, and the plugin's bar-prep, flashcards, drill and irac skills append to it as sessions complete.